Models named in a `fallbacks` list (server-side fallback, a Claude API beta for retrying classifier refusals) are all checked before anything runs. The API takes the request, resolves the settings for each named model, and requires the result to be valid as a direct request to that model. Schemas are a special case. The API may accept one that it can't enforce on a particular fallback model. If so, that model gets no attempt, the entries after it get none either, and the refusal is returned to you.